`interest_rate_curve` supplies the repo proxy in the `/analyze-bond-basis` command of the LSEG Financial Analytics Plugin. The command tells Claude to call this tool for the currency of the bond future, first to list and then to calculate. Claude takes the short-end rate of the curve as a proxy for repo, computes the implied repo rate, and compares that rate with market repo.